**UI specification: the thread panel of a Claude Managed Agents session monitor**

This panel lists the threads of one multiagent session in Claude Managed Agents (beta). The requirements below cover advisor threads, which the platform spawns each time the primary thread consults its advisor model.

**R1. Labeling.** A row is an advisor row when the thread's `agent` is `{"type": "advisor", "model": ...}`. The panel displays that `model`, which is the configured advisor, and nests the row under the primary thread, since `parent_thread_id` points there.

**R2. Capacity counter.** The "child threads: n of 25" counter skips advisor rows. Advisor threads are exempt from the 25-child-thread limit.

**R3. Advice text.** Whether advice can be shown depends on the advisor model's policy, which matches the plaintext and redacted result variants of the Messages API advisor tool. Text content from a plaintext model such as `claude-opus-4-8` is rendered as is. For a redacted model such as Claude Opus 5.6, the content is `[{"type": "redacted"}]` on every client surface, and the panel shows "advice delivered to the agent; not readable here". The agent has still read all of it server-side.

**R4. No reasoning view.** Advisor thinking is never surfaced under either variant, so the row has no expander for it.

**R5. No resend action.** The panel never forwards a `redacted` block in an outgoing event, because such an event is rejected with a 400.

**R6. Two stop controls.** "Skip advice" sends `user.interrupt` with the advisor thread's `session_thread_id`, which abandons the consultation while the agent continues after a generic notice. "Stop session" sends a session-level `user.interrupt`. Its confirmation text states that every thread halts, primary included, and that the advisor thread terminates with no advice delivered.